**`scripts/gate.js`, the citation gate**

`scripts/gate.js` is the citation gate of the fraud-detection skill in Anthropic's anthropics/healthcare repository. It independently recomputes every number that a finding cites. A finding with no citation, or one whose number does not reproduce, is dropped. The skill names this rule "citation-or-zero" and sums it up as: "Every allegation cites a public rule with a value the gate independently recomputes, or it is dropped."